The whole stack at a small event-ticketing company is Node and TypeScript. Its agent reconciles seating charts by running scripts on company servers, and the developer planned to hand-write an HTTP loop that asks for new jobs and launches a container for each.

That loop already exists in the TypeScript SDK for Claude Managed Agents. In a self-hosted environment, where tools execute on the developer's infrastructure, the mid-level work poller is the `WorkPoller` class, imported from `@anthropic-ai/sdk/helpers/beta/environments`. Its constructor takes the client, the environment ID, the environment key and `autoStop`.

```typescript
import { WorkPoller } from "@anthropic-ai/sdk/helpers/beta/environments";

const poller = new WorkPoller({
  client,
  environmentId,
  environmentKey,
  autoStop: false,
});
```

The poller yields work items, and the orchestrator starts a fresh container for each item whose data type is `session`. Turning `autoStop` off is correct when the launched container owns the stop call.